**If I run `/market-trends` from Anthropic's research-agent demo, is there any way to tell which trends are solid and which are shaky?**

The command's prompt provides for that by requesting a rating on every trend. In the research-agent demo of anthropics/claude-agent-sdk-demos, the `/market-trends` slash command file ends with this instruction:

```markdown
Include a "Trend Confidence Score" (High/Medium/Low) for each identified trend.
```

The score has three levels, High, Medium and Low, instead of a numeric scale. It is assigned trend by trend, so each trend identified in the report is meant to carry its own rating. The instruction sits under the Output Format heading of `research-agent/.claude/commands/market-trends.md`.